A backend developer has started using Claude Code on a project written in C# and wants it to have language-aware help with that code, including reports of problems in the files. Anthropic's claude-plugins-official repository has a plugin for this job, named csharp-lsp. It is a C# language server plugin for Claude Code, and it provides two things: code intelligence and diagnostics.

The developer can find it in the repository's `/plugins` folder, which holds the internal plugins that Anthropic develops and maintains. That is a different place from `/external_plugins`, which holds earlier third-party plugins and Anthropic's channel plugins. The setup in the csharp-lsp README consists of installing the csharp-ls language server, and the stated requirement is .NET SDK 6.0 or later.